Feed configuration and Workflow are two of the groups in the regulatory-legal plugin's profile in Anthropic's claude-for-legal repository. Feed configuration covers regulator feeds, paid feed connectors, the cadence of the `/reg-feed-watcher` sweep over those regulators and the digest channel. Workflow covers matter workspaces, the open gaps tracker, the comment deadline tracker and the digest publication cadence. Both appear in the map that `/regulatory-legal:customize` shows.